**Which workflow permission does Claude Code GitHub Actions need to sign in to my cloud?**

*I trimmed the permissions block to contents, pull requests and issues. Now the Azure login for our Microsoft Foundry setup throws an authentication error.*

Check for `id-token: write`. GitHub requires that permission before it issues the OpenID Connect (OIDC) token, and that token is what your cloud provider exchanges for credentials. The same check applies to Claude Code GitHub Actions on Amazon Bedrock and Google Cloud's Agent Platform. The example workflows for all three providers use this block:

```yaml
permissions:
  contents: write
  pull-requests: write
  issues: write
  id-token: write
```

If the error remains, compare the trust configuration's repository condition with your repository and confirm the secret names.